**`type`, `actor` and other shared fields of compliance activities**

`type`, `actor`, `id`, `created_at`, `organization_id` and `organization_uuid` recur across activities returned by the Claude API's `GET /v1/compliance/activities`, including `parent_organization_settings_updated`, `payment_method_updated`, `pending_share_created`, `phone_code_sent` and `platform_agent_created`. `type` names the kind of activity. `actor` is an `APIActor`, a `UserActor`, an `UnauthenticatedUserActor` or one of several other actor kinds. `id` and `created_at` are optional strings, while `organization_id` and `organization_uuid` are optional strings that can also be null.